**Got a reply ending halfway through a sentence with `stop_reason: "max_tokens"`. Why didn't Claude wrap up before the limit?**

Because it had no idea where the limit was. The `max_tokens` value on a Claude API request is never shown to the model, so Claude can't plan around it. The parameter is a backstop: when output reaches the cap, the response is cut off mid-thought and marked this way:

```json
{"stop_reason": "max_tokens"}
```

Record that response as a failed attempt, and don't resend it with the same cap. Raise the limit instead; 64,000 is the usual setting for agentic work unless the Effort parameter documentation recommends another value for your model. To get shorter answers on purpose, describe the output shape in the prompt.